Whole-application approval is the status that a user profile must have before it can cover an entire application for Enterprise Frontier Safeguards (EFS) on Claude Platform. You need one user profile with that approval. When a profile of yours already has it, that profile remains the one to use. Setup may create another user profile along the way, and the appearance of that new profile is no reason to switch.